Kenji's museum kiosk software joins a Zoom video session on Windows, but it behaves in a way he didn't expect and he can't tell which part of his code is responsible. He is about to start adding log lines everywhere.

The Zoom plugin's video-sdk/windows skill advises a different first step: whenever the Zoom Video SDK for Windows behaves unexpectedly, always check the official samples before troubleshooting. They show correct patterns for four things: the message pump (the loop that processes the Windows messages carrying SDK callbacks), the audio connection strategy, error handling and memory management.

VSDK_SkeletonDemo is the simplest sample, a minimal session join found in github.com/zoom/videosdk-windows-rawdata-sample. Kenji can put it beside his kiosk code and compare those four areas.